A freelance web developer types `claude --cloud` in his terminal to hand a task to a Claude Code cloud session, which runs Claude Code on cloud infrastructure. Instead of starting, the command prints "No cloud environment available". On his partner's laptop, the same command prints "Could not create a cloud environment".

The two messages have different causes. "No cloud environment available" means his Claude Code CLI is older than the feature that creates a default cloud environment automatically. "Could not create a cloud environment" means the CLI tried that automatic creation and it failed.

Both people fix it the same way: open claude.ai/code and add an environment from the environment selector. If either of them belongs to an organization that has turned off personal environments, they choose an organization-shared or self-hosted environment instead.